**Classifying attestation activities with a jq filter**

Shell pipelines can compute the classification numbers of an OCSF 1.6.0 event (Open Cybersecurity Schema Framework, an open schema for security events) with a few lines of jq. The input below is one `org_security_control_attestation_updated` activity from Anthropic's Compliance API, and the output is only the classifying part of the event.

```jq
.action as $a
| ({"attested": 1, "changed": 3, "renewed": 3, "cleared": 4, "lapsed": 11}[$a] // 99) as $id
| {
    class_uid: 3004,
    category_uid: 3,
    activity_id: $id,
    type_uid: (3004 * 100 + $id),
    unmapped: {action: $a}
  }
| if $id == 99 then . + {activity_name: $a} else . end
```

**The lookup.** Five actions share four numbers: `attested` is Create (`1`), `cleared` is Delete (`4`), `lapsed` is Deactivate (`11`), and Update (`3`) covers `changed` as well as `renewed`. The filter copies the action into `unmapped.action` because nothing else separates those two updates.

**The default.** The `// 99` alternative catches an action that the lookup lacks. Such an event is Other (`99`), its `type_uid` works out to `300499`, and the last line puts the action text in `activity_name`.

**The constants.** All attestation events belong to class `3004` (Entity Management) in category `3` (Identity & Access Management).

**The arithmetic.** No activity field holds `type_uid`. For any Security posture activity it equals `class_uid * 100 + activity_id`, which here gives `300401`, `300403`, `300404`, `300411` or `300499`. An `attested` input yields `class_uid` `3004`, `category_uid` `3`, `activity_id` `1` and `type_uid` `300401`; the complete event adds `severity_id` `1` and the remaining attributes.